**Odd one: on Claude Platform on AWS, my Claude Managed Agents vault operations appear in CloudTrail, but the rest of my agent calls don't. Shouldn't one product be logged one way?**

The classification splits inside Managed Agents. Vault and webhook operations are Management events, which AWS CloudTrail logs by default. Every other Claude Managed Agents operation is a Data event.

That second category also holds inference, batch, file, skill, model, user profile, and usage and cost report operations. CloudTrail records none of these until you explicitly configure data event logging in your AWS account. Budget for it before switching it on, because data event logging brings additional CloudTrail charges. Once it is configured, your remaining agent calls that go through the AWS gateway can be captured.